# Architecture decision record: Claude Fable 5.2 in a repository migration agent

**Context.** The agent performs multi-hour repository migrations on the Claude API. It uses the advisor tool (beta), in which an executor model gets advice from an advisor model named in the tool definition's `model` field. Today both roles use Claude Fable 5.1.

**Option A: upgrade the executor alone.** Rejected. An advisor must be at least as capable as its executor, so a Claude Fable 5.2 or Claude Mythos 5.2 executor takes only one of those two models as advisor. Keeping Claude Fable 5.1 (or Claude Mythos 5.1) would return a 400 `invalid_request_error`.

**Option B: upgrade the advisor alone.** Valid. `claude-fable-5-2` is accepted as advisor by every executor model, including the current one.

**Option C: upgrade both.** Chosen. The executor becomes Claude Fable 5.2, and the advisor's `model` becomes `claude-fable-5-2` in the same release (`claude-mythos-5-2` is the other permitted value). The release applies to new conversations only, since the advisor's `model` is an edit to `tools`.

**Consequences.**

- The run dashboard prints advice text. A Claude Fable 5.2 advisor returns its advice encrypted, under option B or C, so that panel needs rework.
- Effort, the control for thinking depth, starts at the API default, `high`, where most of the capability gain is already present. The hardest long-running migrations move to `xhigh` once a gain is measured. `max` is kept for measuring the model's ceiling and for rare tasks where time and tokens don't matter.
- The code that trims old messages is removed, because Claude Fable 5.2's prefix check requires an append-only history. Compaction on demand (beta, `compact-2026-09-04` header) replaces it: the agent chooses when older turns become a summary, for example after each finished module.